Aisha's overnight batch job creates agent sessions under an automation role. One MCP tool needs a user to grant consent, and in these sessions the tool call just comes back with an error. She expected a prompt that she could pass along to someone.

Claude Managed Agents (beta) on Amazon Bedrock has an event for an MCP server asking a person to act, `agent.mcp_elicitation` (MCP calls the request an elicitation). The service sends it only when both conditions hold:

1. A person created the session.
2. The session's agent names a gateway that takes that person's token.

On every other session, a tool call whose MCP server asks ends with an error result. Aisha's sessions have a `role_actor` in `created_by`, so her errors are the expected behavior. To receive the event, the work must run in a session that a person created, with an agent that names such a gateway.